When a Model Context Protocol (MCP) notification stream closes, the client has to judge whether the ending was clean. Specification version 2026-07-28 gives it one signal. An abrupt transport drop carries no response, which indicates an unexpected disconnect, and reconnecting at that point is something the client MAY do. A clean close is marked by a message that arrives before the stream ends: the server's completion response to the original `subscriptions/listen` request.